# File checkpointing in the Claude Agent SDK: the basic model

File checkpointing is the Claude Agent SDK feature that lets an application put files back the way they were at an earlier point in an agent session. It watches three tools: Write, Edit, and NotebookEdit. With checkpointing turned on, the SDK backs up a file before one of those tools modifies it, so the app can later return files to any previous state.

A checkpoint is tied to a prompt. Every prompt that your application sends to begin a turn creates one, and the UUID of that user message, read from `message.uuid`, identifies the restore point. Not every user message qualifies. The user messages that deliver tool results also carry a UUID, but those UUIDs are not checkpoints.

To rewind, pass a checkpoint UUID to `rewindFiles()` in TypeScript or `rewind_files()` in Python. Claude Code then removes the files it had created and returns the files it had modified to the content they held at that checkpoint. Some files are left alone, such as:

- symlinks
- hard links
- files whose parent directory now resolves to another location
- files whose backup Claude Code can't read safely

The `skippedLinks` field of `RewindFilesResult` reports how many skips of these kinds occurred. This skipping behavior needs Claude Code v2.1.216 or later.

The rewind acts on the disk only. The conversation is not rolled back: after either method returns, the conversation history and context remain intact, including the turns that came after the checkpoint.